**No cleanup before continuing a truncated turn**

An agent loop might try to tidy a truncated Claude Sonnet 5.5 response by deleting its final placeholder `thinking` block or dropping tool calls. The Claude API procedure calls for neither: the assistant message goes back without edits, and the `user` message after it answers all of its `tool_use` blocks with matching `tool_result` blocks. This applies when an early stop, such as `max_tokens` soon after a tool call, left a last block representing unfinished work, which is a stand-in progress update (beta).